Five NuGet packages connect the Anthropic C# SDK to cloud platforms, each installed separately. `Anthropic.Vertex` is for Claude Models on Google Cloud (Google managed). `Anthropic.GoogleCloud`, whose client is in beta, is for Claude Models on Google Cloud (Anthropic managed). `Anthropic.Bedrock` covers Amazon Bedrock. `Anthropic.Aws`, available in beta, covers Claude Platform on AWS. `Anthropic.Foundry` covers Microsoft Foundry. As an example, this command adds the Bedrock package:

```bash
dotnet add package Anthropic.Bedrock
```